**Something's puzzling me. Claude Code on Bedrock seems to be using Sonnet for little jobs like naming my sessions. Isn't that Haiku's work?**

Normally, yes. Claude Code hands background tasks, session title generation among them, to its small/fast model, and that is usually a Haiku-class model. Amazon Bedrock differs. On the Invoke API, Claude Code runs background tasks on the default Sonnet model, because Haiku may not be enabled in every account or region. In a session that uses only Mantle, they run on the primary model instead.

Two choices of yours change this. Selecting a primary model, for example with `--model`, moves background tasks to that model, and setting `ANTHROPIC_DEFAULT_HAIKU_MODEL` to an ID available in your account moves them to Haiku.